**Request rejected after upgrading web fetch**

*My Claude API app pulls pages and plots charts from them. I bumped web fetch to `web_fetch_20260318` and left my older code execution tool version alone, figuring the two were independent. Now the request is rejected. Why?*

The versions are linked. Alongside web search or web fetch tools dated `_20260209` or later, the API rejects code execution versions older than `code_execution_20260120`. Your app needs code execution for its own purpose, visualization, so keep the tool and upgrade it to `code_execution_20260120` or later:

```json
{
  "tools": [
    { "type": "web_fetch_20260318", "name": "web_fetch" },
    { "type": "code_execution_20260120", "name": "code_execution" }
  ]
}
```

The same rule holds when an application uses code execution for data analysis or file processing next to these web tools.